**Solo developer question: my Claude Console account is just me, with no company attached. Can I go straight to scripting an IP allowlist?**

One step comes first. An IP allowlist, the set of network ranges allowed to send requests, is managed per organization, and the Admin API's allowlist endpoints (beta) need a credential for that organization. Anyone with an individual account in the Claude Console must set up an organization before using them. Once the organization exists, get an Admin API credential for it. An access token with the `org:admin` scope can read the list, and an access token is also what you use to replace the list. Turning the allowlist itself on happens on the Console settings page, not through the API.